**Finance says our Claude token totals look too low since caching went live**

*Our monthly report sums one input field per request. What should it be summing?*

It needs three fields. With prompt caching on the Claude API, the `usage` data splits a request's input into tokens read from the cache, tokens written to it, and tokens after the last cache breakpoint (the `cache_control` marker). The amount actually processed is their sum:

```text
total_input_tokens = cache_read_input_tokens + cache_creation_input_tokens + input_tokens
```

If your report uses only `input_tokens`, it undercounts, because that field is typically much smaller than the total input when caching is effective. Keep the three values separate in your logs as well as the sum, since the breakdown matters for understanding both costs and rate limits.